**A key spanning a parent with the Compliance API turned off**

An API key can cover every organization under a parent organization. When that parent has the Compliance API turned off, the key fails on Get Review Item (`GET /v1/compliance/review/items/{item_id}`, a beta Claude API endpoint) with a 400. The remedy is a new key made in the same organization that created the current key, since the Compliance API is on there; pick "Only this organization" when offered. The code for this case in `error.details.error_code` is `api_key_not_restricted_to_organization`.